New features that fail to show up after moving to the latest Anthropic Python SDK usually have a simple explanation. The upgrade was performed, but the code that calls the Claude API is probably not running the new release. Most likely the Python environment continues to use an older version of the `anthropic` package, which `print(anthropic.__version__)` can reveal from inside the running program.